**Q: I keep seeing Praxis AI mentioned in connection with Claude. What does the company actually build?**

Praxis AI is a small education company in North America, led by CEO David James Clarke IV. It uses Claude in Amazon Bedrock, the AWS service through which it accesses the model, to create AI-powered digital twins of professors. A digital twin in this sense is a virtual teaching assistant. According to Anthropic's customer case study on Praxis, the twins serve students in higher education with personalized support around the clock, and they take some of the burden off faculty.